**Can I check which encryption keys and storage buckets a Google Cloud project uses for Claude, without changing anything?**

Yes. The Claude API has a beta endpoint for this in its organization Providers group, called Get Google-Managed Project Data Controls:

```
GET /v1/organizations/providers/google/projects/{project_number}/data_controls
```

Put the Google Cloud project's number in place of `{project_number}`. The response gives that project's encryption keys and storage buckets for Claude on Google Cloud's Agent Platform, and it reports the status of each region. Changing these settings is the job of a separate endpoint, Update Google-Managed Project Data Controls, which is a `POST` to the same path.